**Error while claiming a Claude gift**

An error during redemption calls for one check: where you are signed in. If you are in the Claude mobile app, switch to Claude on the web and confirm that you are logged in there before trying again. The web is the only place where a Claude gift subscription can be redeemed, so the mobile app won't complete the process.